**Is status 200 proof that a plugin archive downloaded completely?**

*I normally check for `200` and compare the byte count against the advertised size. Will that do for the Claude Enterprise Plugins API?*

Neither check is enough here. A download from `GET /v1/organizations/plugins/{plugin_id}/versions/{version}/content` can be cut short and still carry status `200`. The response also does not state how large the archive is, so you have no expected size to compare with.

Verify that the saved `.zip` actually opens. Python's standard library can do this:

```python
import zipfile

path = "plugin_01Hq3vX8kZcN2mB7pR4tY9wL_pluginver_01Km7tL4pR9xF5sU2zV3jP6q.zip"

with zipfile.ZipFile(path) as archive:
    print(archive.namelist())
```

Count the version as downloaded only after this step succeeds, and treat a file that fails to open as incomplete.